`--approve-harness` makes the Claude API skill's `runner-scaffold.mjs` record a sha over a fixed set of inputs: the runner itself, any lockfile beside it or in the directory it is run from, and `_state.json.harness_paths`. The result is a change detector for those files only. `node_modules/` is outside its reach, as is anything missing from `harness_paths`. When the hillclimb loop later allowlists the runner command for unattended rounds, that allowlist entry is the security boundary and the sha is not.